Before concluding that a file is gone, look at the API key. An upload or download sent to the Claude API from a `limited` cloud sandbox (Claude Managed Agents, beta) can be refused when the key belongs to another organization, and the response text says nothing about that reason. Confirming the key's owning organization is the diagnostic step; a foreign owner means the request should be sent from outside the sandbox. The status that hides this restriction is 404.